**Q: I assumed Claude starts every request by digging through the whole memory/ folder in the productivity plugin. Is that how it works?**

No. The memory-management skill in Anthropic's productivity plugin uses progressive disclosure, meaning that detail is pulled in by stages. Claude is told to load `CLAUDE.md`, the compact working-memory file, for quick parsing of any request. It goes into `memory/` when it needs full context for execution.

The skill illustrates this with a made-up task, drafting an email to "todd" about the "PSR". `CLAUDE.md` identifies the person as Todd Martinez and the acronym as Pipeline Status Report. The profile at `memory/people/todd-martinez.md` then supplies his communication preferences: he prefers Slack and is direct.